An MCP server defined locally, for example in `.mcp.json`, can feed data to Claude Code while it builds an artifact (a web page published to claude.ai), but the page has no way to call that server after publishing. Live data has to come through a connector on your claude.ai account. With Claude Code v2.1.209 or later and a Pro, Max, Ultra, Team, or Enterprise plan, state which connector and which data you want:

```text
Build a dashboard artifact of our open pull requests that pulls the live list through my GitHub connector when the page loads.
```

The result is a connector-backed artifact.